If a provider identifies models by its own IDs, as with Bedrock ARNs, Claude Code can map model IDs to those provider IDs through the `modelOverrides` setting. A different need, starting Claude Code on another model, is met by the `model` setting. User, project, local, and organization-managed settings files all accept both keys.